A procurement specialist is building a checklist that account managers use before suggesting payment options to clients. One row concerns paying Anthropic directly for Claude usage inside a third-party app, and he needs to know which organizations should skip that option.

The feature is linked billing, which connects a Claude Console organization to an app without sharing an API key. During its beta, an organization with HIPAA, FERPA, or CMEK requirements can't link.

The reason lies in where the requests run. Linked requests run in the app's organization, not in the organization that pays. The paying organization's business associate agreement (BAA), its encryption keys, and its retention settings, including zero data retention, therefore don't apply to them. His checklist can ask one question: does the organization have HIPAA, FERPA, or CMEK requirements? If it does, linked billing isn't available to it during the beta.